Customers of an online wine shop chat with an assistant that checks stock, reads photos of crowded restaurant wine lists and sometimes receives a second message while it is still working on the first. The developer is changing the model from Claude Sonnet 5 to Claude Sonnet 5.5 and would otherwise discover the differences by trial and error.

"Prompting Claude Sonnet 5.5" names them in advance. It covers differences from Claude Sonnet 5 in effort calibration, initiative and scope, running without up-front thinking, JSON output on reasoning tasks, user-facing progress updates, tool use in chat, mid-turn user messages, verification on coding tasks, tool-call handling, complex visual inputs, and safeguard refusals.

Stock checks belong under tool use in chat and tool-call handling. The wine-list photos are complex visual inputs. The interrupting second message is a mid-turn user message.